# Case study: quieting two project skills in Claude Code

A developer joins a repository that ships two skills, `legacy-context` and `deploy`. She wants Claude to see less about the first and wants the second gone from her sessions. Neither skill sets `disable-model-invocation: true`, so by default Claude can invoke both.

Her first idea is to add `user-invocable: false` to `deploy`. That would achieve the reverse of her goal: she would lose the ability to invoke the skill, and Claude would keep it. The frontmatter field that stops Claude from invoking a skill through the Skill tool, and removes it from Claude's context entirely, is `disable-model-invocation: true`. Either edit, however, would change a file that her teammates share.

She turns to the `skillOverrides` setting, which the `/skills` menu writes for her. With a skill highlighted, `Space` cycles through its states. One state is labeled `user-only`, the menu's name for `"user-invocable-only"`, and she skips it because it would leave `deploy` in her `/` menu. Pressing `Esc` saves her choices to `.claude/settings.local.json`:

```json
{
  "skillOverrides": {
    "legacy-context": "name-only",
    "deploy": "off"
  }
}
```

Now `legacy-context` is collapsed to its name and `deploy` is turned off entirely. The `"off"` state reaches beyond her terminal's `/` menu: `deploy` also drops out of the command lists advertised to Remote Control clients and Agent SDK callers. When she later invokes `deploy` by its full name, Claude Code returns the `skillOverrides` error and the skill doesn't run.